In spring 2024, a landscape gardener spent her days moving between clients' yards with only an iPhone in her pocket. She jotted questions about planting plans on scraps of paper and saved them for the evening, when she could sit at a computer and ask Claude. She wanted to ask while still standing in the garden.

The Claude iOS app fit that need. Anthropic's Help Center article on the Consumer Terms of Service changes effective May 1, 2024 announced that Claude was available as an iOS app, distributed through the Apple App Store. To get it, she would go to the Apple App Store on her phone. The same terms update was relevant if she then purchased a subscription via an app, because it clarified how users can pay for and manage app-purchased subscriptions to Anthropic's consumer services, such as Claude Pro.